**Handling a missing title when labeling references**

Display code that builds link labels from citations needs a fallback, because one of the two identifying fields is nullable. When the Claude Messages API cites a `search_result` block you provided, it repeats that block's URL or identifier and its title. The identifier, `source`, always arrives as a string, which makes it a dependable fallback label. The `title` field may be null. Citations of this kind are recognizable by their `type`, which is always `"search_result_location"`.